**Keeping the parent ID when recording a stored secret**

An application that tracks secrets held by Claude Managed Agents (beta) needs to remember which vault each one went into. A vault is the Anthropic-managed container, and each individual secret inside it is called a credential. Reading, changing, deleting or archiving that secret over HTTP takes both identifiers, because the path nests the secret under its container. All credential endpoints, including create and list, start with `/v1/vaults/{vault_id}/credentials`.

```
GET /v1/vaults/{vault_id}/credentials/{credential_id}
```